**Decision guide: `view=basic` or `view=full` on the Amazon Bedrock memory endpoints**

The beta memory endpoints of the Claude API on Amazon Bedrock work with memories, which are text documents stored at paths in a memory store. An optional query parameter named `view` (type `BetaManagedAgentsMemoryView`) determines whether each `memory` or `memory_version` in the response includes its `content`. With `full` the text is present, and with `basic` the `content` field is `null`.

| Operation | Default `view` |
|---|---|
| Retrieve | `full` |
| List | `basic` |
| Create | `basic` |
| Update | `basic` |

**You are creating a memory and already hold the text.** Omit `view`. The Create a Memory endpoint falls back to `basic` and returns `content` as `null`, which costs you nothing when the text is still in your program.

**You are creating a memory and want the text in the response.** Set `view=full`. Without it, a create call does not return the content.

**You are listing memories to see what exists.** Stay with the `basic` default, which leaves the text out of every item.

**You are listing memories and need all their text.** Request `view=full`, and plan for small pages: under `full`, a list operation returns no more than 20 items per page.

**You need the text of one particular memory.** Retrieve it, and the `full` default supplies the content with no extra parameter. Retrieval takes the memory's ID, as do update and delete. The ID remains the same when a memory's path changes, so an ID noted from an earlier create or list response is still usable after the memory has moved.